A developer assembling an authorization request for signing in with Claude, which is in beta, includes the required `scope` and the recommended `nonce`, but should omit three parameters found in Claude Platform's shared OAuth parameter list. Sign-in has no use for them. The ones to drop are `user_profile_id`, `connection_auth_target` and `connection_type`.